**@-mentioning files from the VS Code Explorer in Claude Code**

To bring several files or folders into a Claude Code chat in VS Code, select them in the Explorer and right-click. Version 2.1.327, dated November 17, 2026, placed a menu item there that turns the selection into @-mentions in the chat; its label is "Claude Code: Add to Chat". Separately, that version dropped tools that went unused from the VS Code IDE connection, among them openFile, saveDocument and getOpenEditors.